# Project tag values in the beta Claude API

The beta organization reference of the Claude API includes two endpoints for the values of a project tag key. A project tag key has a list of values, and the key is identified in the request path by `project_tag_key_id`. The two endpoints use the same path, and the HTTP method decides whether the call reads the list or adds to it.

```
GET  /v1/organizations/apps/project_tag_keys/{project_tag_key_id}/values
POST /v1/organizations/apps/project_tag_keys/{project_tag_key_id}/values
```

| Endpoint | Method | What it does |
|---|---|---|
| List Project Tag Values | `GET` | Lists the values on a tag key's list |
| Add Project Tag Value | `POST` | Adds a value to a tag key's list |

## Reading the list

List Project Tag Values returns the values ordered by their lower-case form. The sort compares the lower-case version of each value, so capital letters do not determine where a value falls in the list.

## Adding to the list

Add Project Tag Value puts a value on the tag key's list. When the value is on the list already, the endpoint returns that value unchanged.

The same rule covers archived values. If the existing value has been archived, sending it to Add Project Tag Value does not restore it, and it stays archived. Getting a value back from the `POST` call therefore does not show that the value is unarchived. Anthropic's documentation tells callers to check `archived_at` in the response for this reason.